**Q: Isn't a Claude Code workflow just a skill with a fancier name? Both let me reuse something.**

They are different things, and what you get to reuse differs too. A skill is a set of instructions Claude follows, so the instructions are the repeatable part. A workflow is a script the runtime executes, so the orchestration itself repeats.

Claude Code's two other multi-step options follow the same logic. A subagent is a worker Claude spawns, and its worker definition is what's repeatable. An agent team is a lead agent supervising peer sessions, and its team definition is what's repeatable.

Pick a dynamic workflow when the coordination of agents is the thing you want to run again. On the Pro plan, turn workflows on from the Dynamic workflows row in `/config`.